Replying to an agent doesn't guarantee that its thread keeps running. In a Claude Managed Agents (beta) session with async tools, you can send a message or answer a waiting call and see the thread stop and go idle straight afterward. The server was starting to run the thread again, and an error came during that step. Any thread can be affected. The error in this situation is an `exhausted` error from outside a model request, reported as a `session.error` event whose `retry_status` has the type `exhausted`.